`client.Files.Download` retrieves a file from the Claude Files API in the Anthropic C# SDK (12.41.0 or later, no beta header). Its argument is the file ID, and its result is an `HttpResponse`. Two methods read that response: `ReadAsStream()` and `ReadAsString()`.

```csharp
using var download = await client.Files.Download("file_011CNha8iCJcU1wXNR6q4V8w");
await using Stream body = await download.ReadAsStream();
```